**Q: The feed shows a SCIM delete for one of our users, yet they still belong to the organization. Doesn't a delete always take away membership?**

Not always. A second SCIM directory may still list the user. Check the `retained_by_another_directory` field on the `scim_user_deleted` activity returned by the Compliance API endpoint `GET /v1/compliance/activities`. A value of `true` means the deletion removed none of the user's organization memberships, because another SCIM directory still has them listed.

Read a `null` or missing value with care, since it covers three situations: the deletion did remove a membership, the user had no membership to remove, or the outcome was not determined. An empty value alone therefore doesn't prove that a membership was removed.